**Decision guide: update or delist a live plugin in Anthropic's directory**

You maintain a plugin that is published in Anthropic's directory, where people add it from claude.ai, and you are unhappy with what is listed. The developer portal at claude.ai/directory/manage supports two responses with very different effects.

**Start with the numbers.** A published plugin has a **Usage** tab in the portal that reports installs, versions, runs, and error rates. Installs matter here because delisting affects the people who already have the plugin.

**Update when the plugin should stay available.** If your goal is to change what is listed, update the published plugin and leave the listing in place. Merge the change to the tracked branch, which is the branch the directory checks for new versions, and the directory picks up the commit and checks it. The listing keeps serving the last published version until a new one is published.

**Delist when the plugin should leave the directory.** Open the plugin from **Submissions**, open the menu in the page header, and select **Delist plugin**. Weigh three consequences first:

- The action asks the directory to stop listing the plugin, and not every Claude app will necessarily reflect that at once.
- Existing users no longer receive updates, and their installed copy may be removed.
- You can't count on reversing it. **Relist plugin** on the plugin's page sends a request. The directory may apply that request directly or pass it to a reviewer, and it can be declined.

The third point makes delisting a poor way to pause a plugin while you fix it, because the return depends on the directory's decision.